**Which response field names the code that rewrote my conversation history?**

None does. When a `thinking` block fails the preserved-thinking check on a model such as Claude Opus 5.5, the Claude API reports it through `input_transformations`, the 400 text or a diagnosis header, and none of them identifies a line of your code. Tracing takes three tools:

1. The `pattern` and `changed_validated` fields of the `anthropic-thinking-prefix-mismatch` header show where in the request to look. That header is unpublished and may be absent, so treat these fields as hints.
2. A diff of two consecutive requests (`prefix_diff.py`) shows what changed at that spot.
3. A scan of your code shows what wrote the edit.